If the environment pinned on a Claude Tag scope, such as a Slack channel or workspace, hasn't been set up, sessions there fail at the start. The admin needs a working organization-scoped environment pinned in its place, and a missing one is created as organization-shared from the **Cloud environments** page in admin settings, not at `claude.ai/code`. Users see this problem in the thread as "That environment or repo isn't configured for Claude Code. Check claude.ai/code and try again."